**Q: Plugins in our app get installed while a chat is running, so the tool list grows over time. How do we hand Claude new tools without wrecking the reasoning from earlier turns?**

Leave the `tools` array alone and append the change instead. With the Claude API beta `inline-tools-2026-09-15`, every request sends `tools` exactly as the first request of the conversation did. Each later change to the tool set is one new `role: "system"` message appended to `messages`. This is called a tool change by value, because the message carries the tool's full definition.

It works because of how preserved thinking is checked: a replayed `thinking` block verifies only if the conversation before it is unchanged. An appended message moves nothing that was already sent, so the earlier thinking blocks keep verifying.